Learned knowledge about contracts carries from one project to another, and survives plugin upgrades, because the database and observations log sit in one machine-global folder: `~/.claude/data/healthcare/documents/`. To move it, a user sets `$CLAUDE_HEALTHCARE_DATA` to a different parent directory, to which `/documents` gets appended. No sandbox allowlisting is required, since the local server handles creating and writing the folder. This is how Contract Reasoning, a skill in Anthropic's Claude for Healthcare plugin, keeps its state.